**Q: I opened the asset-comps folder in Anthropic's life-sciences repo and found a file about writing style. What voice is Claude supposed to use in these analyses?**

That file, `asset-comps/references/04-writing-style.md` in the GitHub repository anthropics/life-sciences, sets both the writing style and the citation standards for asset-comps analyses. It tells Claude to write like an industry-trained analyst who presents the facts clearly and completely. Four concrete habits follow. Each section leads with its finding. Figures are exact and come with their comparator and population, so a responder rate appears alongside what it was measured against and in which patients. Anything unknown is stated plainly as unknown. Comparisons go in tables.